A colleague has asked Tomás, who looks after software tools for a furniture retailer, to add a support plugin to Claude. He keeps a short inventory of every tool the company uses, so he wants to write down what the plugin contains and which address it connects to.

The plugin is Gleap, and its Claude marketplace listing names three parts. The first is a connector called Gleap, which connects to `mcp.gleap.ai`. The other two are skills, each covering one kind of support task. `draft-support-reply` drafts a reply to a Gleap support ticket, and `triage-inbox` triages the Gleap support inbox.

Tomás records one connector, the address `mcp.gleap.ai`, and two skills: `draft-support-reply` and `triage-inbox`.